`inputResponses` carries a client's answers back to a Model Context Protocol (MCP) server on Streamable HTTP, revision 2026-07-28. After the server returns an `InputRequiredResult`, a result whose `inputRequests` list the input it needs, the client gathers that input. It then retries the original request as a new POST holding the original params plus the matching `inputResponses`. In the specification's example, a `tools/call` sent with id 1 is retried with id 2, and the server answers the retry with the final result.